**Who decides how big a Claude Code agent team is? I have several modules to refactor and I want exactly four workers, all on Sonnet.**

Left alone, Claude chooses the number of teammates based on your task. You can also state exactly what you want in your prompt to the lead, the session that coordinates the team:

```text
Spawn 4 teammates to refactor these modules in parallel. Use Sonnet for
each teammate.
```

One prompt covers both the count and the model. The model you name can still be overridden: `CLAUDE_CODE_SUBAGENT_MODEL_FORCE=1` makes Claude Code ignore it, an installed mod's `agent.spawn` hook can replace it, and an `availableModels` allowlist can block it. Agent teams are experimental and need `CLAUDE_CODE_EXPERIMENTAL_AGENT_TEAMS=1`.